# Who assembles the conversation? A decision guide for Claude Fable 5.2

How much the prefix check on Claude Fable 5.2 affects an application depends on which component keeps the conversation history. The check runs on every request and catches edits to earlier turns. Once `system`, `tools` or a previous message changes mid-conversation, the thinking that already follows the change is invalid. A later request that sends it back receives a 400 error reporting an invalid `signature` in a `thinking` block that "is bound to a different conversation." Sending the identical body again produces the same error.

**Claude Code, claude.ai or the Claude Agent SDK keeps the history.** The prefix check asks nothing of you.

**Claude Managed Agents keeps the history.** The prefix check again asks nothing, but look at the agent's advisor if it has one. That advisor has its own `model` value and is subject to the same model requirements as the advisor tool (a beta feature). When the agent's model becomes Claude Fable 5.2, set the advisor's `model` to `claude-fable-5-2` or `claude-mythos-5-2` as well.

**Your code builds the `messages` array for the Messages API.** Review what happens between one request and the next, looking for any change to the system prompt, the tool definitions or the history.

**Your code builds `messages` and uses the MCP connector.** Find out whether each server's tool list is pinned. For thinking blocks produced by Claude Fable 5.2, a tool list that differs from one request to the next counts as an edit. For blocks from Claude Fable 5.1 or Claude Opus 5.5, it does not. With an unpinned list, test for prefix check failures against `claude-fable-5-2` itself in addition to the model you run today.